**Weird one. Our team relies on AGENTS.md and it worked fine in Claude Code. Yesterday I added a CLAUDE.local.md with a few uncommitted notes for myself, and now Claude acts like it has never seen our conventions. What did I break?**

The new file caused it. By default, Claude Code reads `AGENTS.md` only when no `CLAUDE.md`, `.claude/CLAUDE.md`, or `CLAUDE.local.md` exists in the working directory or above it. Your personal `CLAUDE.local.md` counts in that check, so Claude stopped reading `AGENTS.md` for you.

You don't have to give up the notes. Type `/config` in a terminal session and set **Project instructions** to `claude-md-and-agents-md`. Claude then reads your `CLAUDE.local.md` and the team's `AGENTS.md` together.